Cataloguers at an auction house work through estate lots with an assistant on Claude Fable 5.1. Three housekeeping habits keep its payload lean. A house-style reminder is added to each turn and deleted on the next. Past-sale lookups are trimmed once they are old. The earliest photos fall away when a size cap is reached.

Each habit removes content from a turn that was already sent to the Claude API. Claude Fable 5.1 has preserved thinking: every `thinking` block's `signature` records all messages before the block, and the API requires the resent conversation to match. A stripped reminder, a trimmed tool result or a dropped image invalidates the thinking blocks after it, with `drop_block` (reasoning lost) or `error` (request fails) as the result.

The reminders, lookups and photos should stay as first sent. The API's own context editing and threshold compaction never count as edits.